A property-management firm's engineer typed her tunnel's address by hand from a chat message, and she assumes the installer will complain if she swapped two characters.

It will not. In an MCP tunnel deployment for Claude Enterprise, the setup component, the part of the stack that can create certificates, has no way to detect a wrong domain. The check has to be done by a person. She asks an Owner (someone with the Owner or Primary Owner role) to open the tunnel's page in claude.ai and compare its **Tunnel ID** and **Domain** with what she configured.

The file to compare depends on the deployment method. Docker Compose keeps the values in `.env` as `TUNNEL_ID` and `TUNNEL_DOMAIN`, and Helm keeps them in `values.yaml`. The ID starts with `tnl_`, and the domain looks like `abc123.tunnel.anthropic.com`.